# Worked example: models in a chain of nested Claude Code subagents

In Claude Code, a nested subagent is one that another subagent spawns. This example traces which model each worker gets.

The main conversation runs on Opus. A custom subagent with no `model` field, started from that conversation, would by default run on the same Opus model, because a custom subagent follows the conversation that starts it. The reviewer below opts out by setting the field:

```yaml
---
name: reviewer
description: Reviews recent code changes
model: haiku
---
```

The reviewer runs on Haiku. For anything it spawns, the parent is the reviewer, so these run on Haiku by default:

| Spawned by the reviewer | Model |
| :- | :- |
| Custom subagent with `model: inherit` | Haiku |
| Custom subagent with no `model` field | Haiku |
| Built-in Explore, Plan, or general-purpose subagent | Haiku |
| A fork | Haiku |

Here `inherit` refers to the spawning subagent's model, not the main conversation's Opus. To run a nested subagent on something else, name that model in its definition, for example `model: sonnet`.

Now suppose `CLAUDE_CODE_SUBAGENT_MODEL_FORCE` is turned on, which requires Claude Code v2.1.257 or later. Claude Code then ignores the `model` field in subagent definitions, so neither the reviewer's `model: haiku` nor a nested `model: sonnet` has any effect, and Claude can't supply a model when starting a subagent. A fork, and a skill that runs in a subagent with `model: inherit`, remain on their parent conversation's model.